**Finding a Slack channel in Claude Tag without typing its name**

An admin who holds only a channel ID, or a link copied out of Slack, can still reach that channel's settings in Claude Tag. Pasting the link works, typing the ID works, and the ordinary channel name works too. To see a workspace's channels together, the admin searches for the workspace by name. All of these lookups go through one control: the search field on the **Channels** tab under **Claude's access** in the Claude Tag admin settings.